**`{"type": "adaptive"}` and responses with no thinking block**

The `thinking` setting `{"type": "adaptive", "display": "summarized"}` does not put a thinking block (Claude's reasoning) into every Claude API response. Anthropic's inventory agent on `claude-opus-5-6` illustrates this with a follow-up turn that begins with a tool call and reasons afterwards:

```text
> How about MUG-9? Can both share one order?
[tool_use] MUG-9
[thinking] 300 units at 30 a week is 10 weeks. Both come from SUP-2, with a 200-unit minimum.
```

A loop that branches on each block's type and appends `response.content` whole handles such a response like any other.